"Turn on usage credits" and "Enable extra usage" are two labels for the same toggle in claude.ai Organization settings, at https://claude.ai/admin-settings/usage. A seat-based Claude Enterprise organization has to switch it on before using the Spend Limits API. Organizations on a usage-based Enterprise plan have no usage credits setup to do. When the toggle can't be turned on, help is available from the primary owner, an organization owner or the Anthropic account team.